**Relabeling the pinned Fable row in Claude Code's `/model` picker**

Text starting with `Custom Fable model` in the Claude Code `/model` picker is the default description of a pinned Fable model, meaning the ID set with `ANTHROPIC_DEFAULT_FABLE_MODEL`. Changing that text is the job of `ANTHROPIC_DEFAULT_FABLE_MODEL_DESCRIPTION`. For the row's title, Claude Code falls back to the model's name when the pinned ID is recognized and to the pinned ID when it is not. A title of your own goes in `ANTHROPIC_DEFAULT_FABLE_MODEL_NAME`.